Tomasz has inherited a Ruby automation service pinned to an early build of Anthropic's library. His manager asks what that build was able to do: let the model reason before answering, operate a desktop, or answer without invoking any tool.

The pinned build is version 0.1.0-alpha.1 of the Anthropic Ruby SDK (anthropic-sdk-ruby), released on 2025-04-08, and it covered all three. It added claude-3.7 together with support for thinking. It added the `computer-use-2024-10-22` beta for computer use, which was a beta feature. It added support for disabling tool calls. A new Haiku model came in the same release.

Tomasz should not treat that list as current. Later Ruby SDK versions changed the lineup: 1.3.0 (2025-07-28) removed older deprecated models, and 1.16.0 (2025-11-24) added Claude Opus 4.5 and Computer Use v5.